Four different session labels appear in the logs of a recipe-sharing site, all using one role on the bucket that holds its retained Claude data, and the on-call engineer expected one label per role. Four is correct for the maintenance role that Claude Platform's Enterprise Frontier Safeguards (EFS) template creates for a customer-held Amazon S3 bucket. `anthropic-efs-${RoleDigest}-maintenance` accepts these source identities, which are purpose labels: `anthropic-efs-maint-manifest`, `anthropic-efs-maint-rewrite`, `anthropic-efs-maint-reclaim` and `anthropic-efs-maint-backstop`. All four share the statement `ReadWriteSoftDeleteRetentionPrefixes`:

```yaml
Action: ["s3:GetObject", "s3:GetObjectVersion", "s3:PutObject", "s3:DeleteObject", "s3:AbortMultipartUpload", "s3:ListMultipartUploadParts"]
```

It applies under `slab/`, `media/` and `slab-manifest/`, and to the same folders under `safeguards-data/`. The list has no `s3:DeleteObjectVersion`. Because the bucket is versioned, a delete through this role is a soft delete, and the role never removes an object version.